Claude Sonnet 5.6, Sonnet 5.5, Sonnet 5, Sonnet 4.6 and Claude Haiku 5.5 are the Sonnet and Haiku models with data residency, the Claude Platform feature whose `inference_geo` setting controls where inference runs. Each is listed on the Claude API, Claude Platform on AWS and Claude Models on Google Cloud (Anthropic managed). The first two platforms list them for both the Messages API and Managed Agents, while the Google Cloud platform lists the Messages API alone. No Haiku model other than Haiku 5.5 appears.